**Why is my colleague being forced to set a $50 monthly limit when linking to our brand-new Linked billing app? Anthropic invoices us, so shouldn't the restrictions be off?**

Invoiced billing doesn't lift them. Every new Linked billing app on Claude Platform (a beta OAuth feature) begins with the **Testing** status, including one owned by an organization that Anthropic invoices for API usage.

Until the app is live, only people on its **Test users** list can link, and each must set a monthly spend cap of $50 USD or less. The approval page doesn't offer **Continue without a limit**. Testing also uses real money.

The exceptions for invoiced organizations start at publishing: no review and no domain proof. Once the app is live, your colleague's saved cap stays in place, and their organization can raise or remove it.